Whenever Declan edits the prompt behind his homework helper app, he types the same single question into Claude and judges the whole prompt by that one reply. His template has one input:

```python
prompt = f"""
Please answer the user's question:

{question}
"""
```

Declan needs an evaluation dataset, the second step of a prompt evaluation workflow. An evaluation dataset holds the sample inputs that get merged into a prompt for testing. Because his prompt's only input is the user's question, his dataset is a collection of different questions, such as:

- What's 2+2?
- How do I make oatmeal?
- How far away is the Moon?

Each question later fills the `{question}` placeholder to form a complete prompt, which is sent to Claude so the response can be graded.